Only one component needs a public URL when cloud agents drive Minecraft bots on participants' machines, provided that the bots connect outward. Each bot makes an outbound WebSocket connection to `/relay/ws` on a shared event server, and the cloud agent addresses the bot through the MCP path `/p/<key>/mcp` on that server. No participant sets up a tunnel. This is the network design of Agent Battle, Anthropic's workshop demo on Claude Managed Agents in the anthropics/cwc-workshops repository.